Where a Claude request travels on Amazon Bedrock (`bedrock-runtime`) is decided by the first part of the model ID. Routing through Australia comes from the `au` prefix and routing through Japan from `jp`, since regional endpoints carry the name of their geography. Routing that is not tied to one geography comes from `global`, as in `global.anthropic.claude-opus-4-6-v1`. A prefix that works for one model may not exist for another, because Claude models differ in which endpoint types they offer, and the list of API model IDs shows this per model.